A technical writer named Omar keeps seeing two kinds of community teams mentioned in Model Context Protocol (MCP) discussions. He has traced the names back to an earlier proposal, SEP-994, but wants to know where their purpose and rules were pinned down.

The place to look is SEP-1302, an MCP proposal created on 2025-08-05. SEP-994 had introduced the notion of "Working Groups" and "Interest Groups" as MCP sub-communities for discussion and collaboration. SEP-1302 then formally defined both terms in four respects: what the groups are meant to achieve, how they can be created, how they are governed, and how they can be retired.

Omar can credit SEP-994 with introducing the idea and SEP-1302 with the formal definitions. He should note that SEP-1302 is Final and kept as a historical record, so later changes are not reflected in it.